**Typed support for switching tools between turns**

To build a request that surfaces a hidden tool or revokes one midway through a Claude conversation, with SDK types describing the blocks, use the beta side of the client. Mid-conversation tool changes need a beta header, either `inline-tools-2026-09-15` or `mid-conversation-tool-changes-2026-07-01`, and are unavailable on Claude Sonnet 5. The place where the Claude SDKs define types for the two blocks involved, `tool_addition` and `tool_removal`, is `client.beta.messages`.